**Localhost binding and authentication for MCP Streamable HTTP servers**

Binding to localhost (127.0.0.1) limits where a Model Context Protocol (MCP) server listens. Under Streamable HTTP, revision 2026-07-28, a server running locally SHOULD bind only to 127.0.0.1 and not to all network interfaces (0.0.0.0). Servers SHOULD also implement proper authentication for all connections. These two measures accompany the required validation of the `Origin` header. Without these protections, attackers could use DNS rebinding to interact with local MCP servers from remote websites.